Minimizing the data shared outside Google Cloud mattered to Sentry when it compared multiple AI models for its debugging agent, Seer, since security was a heavy factor in the choice. According to Sentry's Indragie Karunaratne, the arrangement it settled on kept data residency intact for customers and meant no new subprocessor had to be added. That arrangement was Claude, run through Vertex AI.